To keep Claude Code from publishing session output as a private web page on claude.ai, turn off the Artifact tool with `enableArtifact: false`. You may find an older key doing the same job: the deprecated `disableArtifact`, whose `true` value still turns the tool off. Setting that older key to `false` accomplishes nothing, since Claude Code disregards the value, so delete the key when you want the tool left on.